**Q: Wouldn't the road trip planner give better answers if I switched on web search?**

Switching it on would defeat the point of the demo. The road trip planner in `anthropics/claude-quickstarts` keeps both `web_search` and `web_fetch` disabled on its Managed Agent, and its CLAUDE.md lists this as an invariant to preserve when editing.

The app is meant to show the planner calling the National Park Service and Windy APIs with vault credentials, keys that the agent never holds. According to the quickstart's CLAUDE.md, with the web tools turned on the model answers from the open web, and the vault credential demo then proves nothing.